**The Small Business Plugin: An Overview**

Anthropic publishes a plugin titled "Small Business — Your AI Business Assistant" in the GitHub repository anthropics/knowledge-work-plugins. In that repository, a plugin is a bundle of skills, connectors, slash commands and sub-agents for a specific job function. This one is aimed at running a small business, and it gives Claude 44 skills that span finance, sales, marketing, operations and hiring.

The skills are sorted into seven groups. Finance is the largest, with 12 skills. Sales & leads and Marketing have 8 each, Operations & hiring and Setup & building have 5 each, Customers & proposals has 4, and Briefings has 2. Eleven of the 44 are workflows, meaning skills that chain other skills together. Examples are close-month and plan-payroll, and a workflow has an approval checkpoint at every step.

An owner does not have to learn these names, because the plugin includes a router that understands plain English. According to the plugin's README, nothing needs to be memorized: the owner states a need, such as "I'm stressed about making payroll," "a customer is angry" or "who owes me money?", and Claude picks the right skill and walks the owner through it.

The README also sets a limit on what the plugin is for. It assists with small business workflows, but it does not provide financial, tax, legal or HR advice. All outputs should be reviewed by the user before use and, where appropriate, by a qualified professional as well.

The version that the README gives as current is 1.35.4, dated 2026-12-16.